**Letter to a new teammate: session resources in Claude Managed Agents**

Welcome aboard. Your first ticket touches session resources in Claude Managed Agents, which is in beta (header `anthropic-beta: managed-agents-2026-04-01`), so here is what I wish I had known.

A resource is something attached to a session, and you will meet three types: `file`, `github_repository` and `memory_store`. The type decides when you can attach it. Files and GitHub repositories can join a session that already exists, through AddResource, `POST /v1/sessions/{session_id}/resources`. A memory store has to be part of the request that creates the session; there is no later chance.

Check the environment type before you write any attach logic. A self-hosted environment takes `memory_store` and nothing else, again only at creation. It rejects `file` and `github_repository`.

You will probably type `create` from habit. The SDK method for AddResource is `add`:

```
Python, TypeScript:  client.beta.sessions.resources.add
Go:                  client.Beta.Sessions.Resources.Add
```

When you are unsure what a session holds, ask the API. ListResources, `GET /v1/sessions/{session_id}/resources`, shows everything attached. GetResource, `GET /v1/sessions/{session_id}/resources/{resource_id}`, returns a single entry. To take a resource off the session, send `DELETE` to that same single-resource path, which is DeleteResource. In Python and TypeScript those three methods are `list`, `retrieve` and `delete` on `client.beta.sessions.resources`, and in Go they are `List`, `Get` and `Delete` on `client.Beta.Sessions.Resources`.